**Prompt caching on short sessions and on a triage agent**

Prompt caching saves more when a task has more turns, because shorter loops re-read less. Anthropic priced recorded token counts at each model's default effort. For Claude Haiku 5.5 on a Claude Managed Agents task set with short sessions, average token cost per task without caching was 1.7 times the cached cost. For a small Claude Sonnet 5.5 agent that triages bug reports, it was 7.3 times. These results are internal and directional.